**Q: I tab away from VS Code while Claude Code works and miss it when it's waiting on me. Can it ping me? And what's this new caching warning?**

It can. Claude Code 2.1.354 (December 21, 2026) added optional system notifications to the new look of the VS Code extension, for when Claude needs you while you're in another window. You have to turn them on with the `claudeCode.systemNotifications` setting.

The warning came in the same release. The VS Code extension shows it when `DISABLE_PROMPT_CACHING`, or a per-model variable such as `DISABLE_PROMPT_CACHING_OPUS`, turns prompt caching off. It is dismissible, so you can close it if you disabled caching on purpose. Otherwise, look for one of those variables in your environment.